An engineer building a design review tool assumed that each participant could show only one thing at a time, so he planned to track one share per person. Then a colleague asked what would happen if an architect showed her screen and a whiteboard together.

The Windows Video SDK guide in the Zoom plugin, a partner-built Claude plugin for Zoom integrations, addresses that assumption directly. It says screen share subscription in the Zoom Video SDK is fundamentally different from video subscription. A user has one video stream but can have multiple active share actions at once, which is called multi-share. A screen plus a whiteboard is the guide's own example.

Each `IZoomVideoSDKShareAction` object passed in the `onUserShareStatusChanged` callback represents one specific share stream. The engineer should therefore track shares by share action, as the guide's example does:

```cpp
std::map<IZoomVideoSDKShareAction*, bool> activeShares_;
```